**Is there an official AWS recipe for Claude apps gateway that I can run in production as-is?**

There is an AWS walkthrough in the Claude Code docs, but it isn't meant to be run unchanged. It provisions Claude apps gateway with Amazon Bedrock as the model upstream, the service that the gateway forwards model requests to. For compute you choose between Amazon ECS on AWS Fargate and Amazon EKS. Anthropic describes the configuration as a working example for customer-managed infrastructure, and not as a supported production deployment. It shows one way to run the gateway on AWS so you can see how the pieces connect, and you are expected to adapt it to your own environment afterward. The requirements that hold on any platform are in the gateway's deployment guide.